**SEP-2207 rejected mandating `offline_access` in resource responses**

SEP-2207, the Model Context Protocol (MCP) refresh token proposal created 2026-02-04, considered requiring resource responses to include `offline_access`, the scope that clients use to request refresh tokens explicitly. It rejected the idea because it misrepresents the resource's requirements and creates an anti-pattern. A resource never requires refresh tokens. The accepted text goes the other way: MCP Servers SHOULD NOT put `offline_access` in the `scope` parameter of `WWW-Authenticate` headers or in `scopes_supported` of Protected Resource Metadata.